**Seeing which workspaces a service account belongs to**

*I'm reviewing what our CI identity can reach in the Claude Console organization. Is there a call for that? Also, I added it to a workspace a moment ago and want to confirm it stuck.*

The Admin API lists a service account's workspace memberships. In the Python SDK (`anthropic>=1.1.0`), using an `org:admin` OAuth token since Admin API keys are rejected on these endpoints:

```python
for m in client.beta.organization.service_accounts.workspaces.list(service_account.id):
    print(m.workspace_id, m.workspace_role, "implicit" if m.implicit else "explicit")
```

Each membership carries a `workspace_id`, a `workspace_role` and an `implicit` flag, which separates a role the account has automatically from one you granted. For your confirmation check, allow a little time: a grant made seconds ago can take a moment to show up in this list, so its absence right away doesn't mean it failed.